Apollo.io's connector for Claude, which links Claude to the Apollo B2B sales intelligence and sales engagement platform, includes search and lookup tools. Four of them are named for searching people, organizations, contacts, and sequences, and a fifth is named for getting job postings. The Claude marketplace listing gives them as:

```
apollo_search_people
apollo_search_organizations
apollo_search_contacts
apollo_search_sequences
apollo_get_job_postings
```